A word cloud of "what our people ask Claude" at a coffee-roasting company is dominated by phrases from the company's style guide, which no employee typed. The developer built it from the user text in Compliance API transcripts of local sessions, the ones run on staff machines under Claude Enterprise accounts.

Skill content explains the noise. In a local transcript, a skill's content appears when the client sends it as message content, and the transcript does not distinguish it from other user text. With no marker separating the two, counting all user text as human typing sweeps in the style-guide skill as well.

Switching the word cloud to remote sessions, which run in the cloud, would not remove skills from the data, because remote transcripts include skill content too.